Rewriting the thinking type to `adaptive` is part of replaying captured Claude Messages API requests to measure preserved-thinking drops, meaning `thinking` blocks removed after history edits. Types `enabled`, `between_tools` and `disabled` all become `adaptive`, and a request with no `thinking` configuration receives this one:

```json
{"type": "adaptive"}
```

The verdict is unaffected by any of these rewrites. For Claude Fable 5.2 the added configuration matches existing behavior, because a request without the `thinking` key already runs with adaptive thinking there.